**Q: Claude Code cloud session won't launch from my local repo: "The GitHub App preflight failed transiently." Fix?**

Wait a moment and run the same command again. The error means your repository bundle failed to build or upload while the check on whether the cloud can clone from GitHub hit a temporary error. Once that GitHub check passes, Claude Code can start the session from a GitHub clone, and the failed upload stops blocking the launch.

If repeated attempts fail, read the beginning of the message, for example `Could not upload repo bundle (<error>)`. That part names what stopped the upload. When the cause is something you can fix, fixing it lets the session start from your local repository instead.